The corporate-legal `/written-consent` skill in Anthropic's claude-for-legal repository sets three standards for how Claude reports a state's written-consent rules. Claude is to cite the controlling statute section along with any charter or bylaw provisions it relied on. It is to verify that the law is current, since state corporate codes are amended regularly. Where it is uncertain, it is to flag the point for attorney verification rather than state a rule it has not confirmed.